**I'm new to tool use and curious: once I tell Claude that a tool call failed, what actually happens next?**

When your application returns a `tool_result` block marked `is_error: true` through the Claude API, Claude receives both the flag and the error text. From there it can retry the call with corrected input, ask the user to clarify, or explain the limitation it hit.

Take a calendar agent running on `claude-opus-5-6`. The user asks for an all-hands with 15 people, and the `create_calendar_event` tool fails with "Too many attendees (max 10)". An expected reply from that model says the calendar allows only 10 attendees per event, then offers to split the meeting into two sessions or asks which 10 people to prioritize.